**Armanino's path to its first Claude-powered product, stage by stage**

Anthropic's case study on the accounting firm Armanino gives no calendar dates, but the work it describes falls into four stages.

**Stage 1: the goal.** AJ Yawn, Partner in Charge for Product and Innovation, headed the firm's AI initiative. "We want to lead the industry on adopting AI for critical accounting workflows," he said. His software engineers were building a platform so that everyone at Armanino, from auditors to consultants, would have AI capabilities at hand.

**Stage 2: the evaluation.** The models available on Amazon Bedrock went through a formal evaluation led by Maliq Lawrence, a Product Manager at Armanino. Lawrence found the responses of many other LLMs (large language models) too robotic for customer-facing workflows, whereas Claude, in his words, "provides a really personalized feel." The only Claude models that the case study names are the Claude 3 model family.

**Stage 3: the two-week build.** The first AI-powered product was a tool that auditors use to request documents from clients. Two weeks passed between the idea and live production. When a client sends an incorrect document, the tool has Claude automatically generate a formal note that explains the problem and gives the client detailed guidance. Yawn's requirement was that the experience "act like a seasoned auditor." Recalling demos of the feature, he said the team received glowing feedback.

**Stage 4: the next features.** At the time of the case study, Armanino's AI lab was already working on new features to support testing and documentation workflows. "This is really just the start for us," Yawn said.